A workflow program in Claude Managed Agents dynamic workflows (beta) can repeat work and make choices inside a phase, which is a named stage of a run. The program, written by the session's agent, can choose its next step from what an agent returned. For example, it can have a draft revised until a review passes or until a set number of rounds is used up.